**Q: Where's the sweet spot for quality per token on Claude Opus 4.7? I'd rather not overpay, but the work isn't trivial.**

It is often `high`. Effort (`output_config.effort` in the Messages API) controls how many tokens Claude spends, and on Claude Opus 4.7 `high` suits advanced use cases that still need to balance intelligence against token consumption. It is also the API default. For an average workflow where you want good results at reduced cost, use `medium`. Reserve `max` for frontier problems: on most workloads it adds significant cost for relatively small quality gains, and on some structured-output or less intelligence-sensitive tasks it can lead to overthinking. Coding and agentic work is the exception to starting at `high`; begin those at `xhigh`.